**Where `{"type": "auto"}` can be placed in Claude Managed Agents**

`{"type": "auto"}` is the `permission_policy` value that hands evaluation of each tool call to the server in Claude Managed Agents. Every location that accepts a `permission_policy` accepts it: the `default_config` of a toolset, a single entry in `configs`, or a custom tool. The toolset may be the built-in agent toolset or an `mcp_toolset`. Neither toolset kind uses `auto` by default, so it must be set explicitly.

```json
{
  "type": "agent_toolset_20260401",
  "default_config": { "permission_policy": { "type": "auto" } },
  "configs": [
    { "name": "web_fetch", "enabled": false },
    { "name": "web_search", "enabled": false }
  ]
}
```